Suppose reps have been talking in Slack about a competitor's slow implementations, and the deal notes in the CRM say the same thing. When Claude can see both, it gives that weakness emphasis in the competitor's battlecard, the reference card used by the sales team. This cross-checking comes from connecting several sources to Claude: the CRM supplies sales data, Google Drive supplies competitive research documents, and Slack supplies team discussions. Patterns that Claude finds across the three make the battlecards richer in context.